One step in giving a Terraform pipeline control over Claude API organization resources has to happen in the Claude Console and nowhere else. The pipeline, running the beta Anthropic provider, needs an organization-level credential, and it gets one through federation to a service account whose `organization_role` is `admin`. The Console-only piece is the federation rule with the `org:admin` scope that targets that service account.